Once a quote-request package is released, a buyer has to settle which suppliers to ask, what goes to each, and who is still silent. That buyer keeps control throughout: sending each email personally and making each decision, including the award and any judgment that an unresponsive supplier is out. Drafting, tracking and comparing are the assistant's only jobs. In the Claude for Manufacturing plugin, this division of labor is called the supplier loop, and it makes up steps 8 to 10 of the `supplier-quote-request` skill, set out in the file `reference/supplier-loop.md`.